**Q: Does Allow local MCP servers only affect interactive terminal sessions? We also use VS Code, scripts, and the Agent SDK.**

It reaches further than the interactive terminal, on one condition. In sessions that use the developer's sign-in to your organization, Claude Code also follows the switch in VS Code, in `claude -p` scripts, and in Agent SDK apps.

**Allow local MCP servers** is on the **Connectors** page of the Enterprise Admin Console, under **Organization settings > Desktop 3P**. When it's off, Claude Code doesn't start the local (stdio) MCP servers that developers, projects, and plugins add. It requires Claude Code 2.1.335 or later, and it doesn't cover servers that Claude Code reaches at a URL, including a `localhost` address.